# Code review: a fingerprint helper for an Argo CD tunnel install

A pull request adds a shell helper for a Claude Enterprise MCP tunnel on release 3.0.0 or later. The install is deployed with Argo CD under the name `tools-tunnel`, and it does not use its own server certificate. The helper should print the fingerprint of the install's certificate authority (CA).

**Submitted:**

```bash
sudo cat data/ca.crt | openssl x509 -noout -fingerprint -sha256 | cut -d= -f2 | tr -d : | tr A-F a-f
```

**Comment 1: wrong certificate location.** `data/ca.crt` is where a Docker Compose install keeps its CA certificate, inside the deployment directory. Argo CD and `kubectl apply` installs (Kustomize too) follow the Helm command here, which reads the `ca.crt` key from a Kubernetes secret and base64-decodes it.

**Comment 2: use the install's name.** The standard Helm command says `kubectl -n mcp-tunnel get secret mcp-tunnel`. This install has another name, so `tools-tunnel` replaces `mcp-tunnel` in both places.

**Revised:**

```bash
kubectl -n tools-tunnel get secret tools-tunnel -o jsonpath='{.data.ca\.crt}' | base64 -d |
  openssl x509 -noout -fingerprint -sha256 | cut -d= -f2 | tr -d : | tr A-F a-f
```

**Comment 3: state when the helper does not apply.** Two cases deserve a header comment:

- **Releases before 3.0.0.** The fingerprint commands are not meant for them. The Anthropic account team provides the fingerprint, and no certificate should be revoked before it is in hand.
- **Your own server certificate.** If this install ever serves one, the input changes to the `ca.crt` of the CA that signed the deployed `tls.crt`. That holds on any deployment type, Kubernetes included.

With the revision and the header comment, the reviewer approves.